Push or poll is the choice in front of an engineer who is designing transcript capture for a Claude Enterprise organization. Polling puts the work of asking on your side, through calls to the Compliance API. Pushing has Anthropic send transcript frames to an HTTPS endpoint you host, in real time, as governed requests occur. The push option comes from Inference hooks, which only Claude Enterprise organizations have: run the AI security server that receives those frames as an always-allow server, replying `{"action": "allow"}` every time and persisting each frame afterward.